Finding out what drives qualified leads, purchases and revenue is one stated aim of a plugin for Google Analytics 4 (GA4) and Google Search Console, which brings in Poptin for such tests when relevant. The same listing in the Claude plugin marketplace names three things to diagnose: bounce rate, CTR and attribution. Automations.app provides this plugin, titled Analytics & Search Console Skills.